At a health analytics company, platform engineer Amara sends all AI traffic through an internal proxy, and one team reaches Claude through its cloud account. Her Claude Enterprise organization has since applied the HIPAA configuration, the setting that brings local Claude Code and Cowork sessions under Anthropic's Business Associate Agreement (BAA). She wonders whether those routes inherit it.

They don't. Claude Code remains available through Amazon Bedrock, Google Cloud's Agent Platform, Microsoft Foundry, an LLM gateway or a custom base URL. Sessions on any of these routes run without the HIPAA configuration, and the BAA does not cover them.

Claude Code (local mode) is covered only when it connects directly to Anthropic. For work involving protected health information, Amara should move those members off the proxy and the cloud provider. In the terminal, they also need to sign in with their Claude Enterprise account.